**Q: A box saying "Teach auto mode about your environment?" popped up in Claude Code. What triggered it, and can I make it go away without losing the feature?**

Claude Code shows that dialog at the end of a turn when two things are true: auto mode has blocked several actions, and you still have no `autoMode.environment` entries. Those entries tell the auto mode classifier which repos, buckets, and domains your organization trusts. The dialog offers to run `/auto-mode-setup`, the command that drafts the entries from your project and your recent sessions in it.

To stop the offer, select **Don't show again** in the dialog. That choice keeps the command, so you can still type `/auto-mode-setup` yourself later.